Allowed hosts on an AWS role or Google Cloud connection in Claude Tag's federated agent access limit which cloud services Claude calls. They don't limit which accounts or projects Claude reaches. A host such as `s3.us-east-1.amazonaws.com` or `storage.googleapis.com` serves every customer of that cloud, so allowing the host doesn't confine Claude to your own AWS account or Google Cloud project.